**Vim undo with `u` followed by `←` (Claude Code v2.1.221)**

Vim editor mode in Claude Code supports `u` for undo, and `←` on an empty prompt switches to agent view, the research-preview screen for background sessions. Claude Code v2.1.221 changed how the two interacted. With vim editor mode on, pressing `←` right after undoing the prompt back to empty with `u` asked for the same confirmation as deleting the text or moving through prompt history, and switched only on the second press. Before this release, the press switched immediately.